Setting the encryption keys or buckets for Claude Models on Google Cloud (Google managed), whether for a project or for a single user profile, can't be done with a Console Admin API key. The Claude Console setting **Allow API keys to perform sensitive actions** doesn't change that, as such a key has no owning user or service account. The restriction covers the requests whose paths end in `data_controls`.